While decommissioning an old system, an identity administrator wants his Rust cleanup script to retire a federation issuer from his Anthropic organization. He types `.delete(` after the accessor and finds nothing by that name.

In the Anthropic Rust SDK (`anthropic-sdk-rust`), `client.organization().federation().issuers()` has no delete method. It has `archive(IssuerArchiveParams)`, which calls `POST /v1/organizations/federation_issuers/{federation_issuer_id}/archive` and returns a `FederationIssuer`.

```rust
// params is an IssuerArchiveParams
client.organization().federation().issuers().archive(params).await
```

To locate the entry first, he can call `list(IssuerListParams)`, which returns `Page<FederationIssuer>`. Three other methods return a `FederationIssuer`: `create(IssuerCreateParams)` calls `POST /v1/organizations/federation_issuers`, while `retrieve(IssuerRetrieveParams)` sends `GET` and `update(IssuerUpdateParams)` sends `POST` to `/v1/organizations/federation_issuers/{federation_issuer_id}`.